`GHA_Deploy` would not be a valid name for a Claude Platform federation rule, since it contains uppercase letters and an underscore, whereas `gha-deploy` is fine as long as no other rule in the organization uses it. Service accounts and federation issuers in Workload Identity Federation (WIF) follow the same constraints: at least 1 and at most 255 characters, unique per resource type within the organization, and matching the regular expression `^[a-z0-9-]+$`.